Credits already sitting in a linked Claude Console organization can still be spent on the Claude API up to their expiry date, even though no further monthly credits arrive once the subscription ends. That rule governs the API credits included with Claude Max, Ultra, and Team plans in three cases: a cancellation, a refund, and a downgrade to a plan that isn't eligible.